**Q: I'd love a little script that has Claude look over a function for bugs. Is that a big project?**

About 20 lines of TypeScript in one file will do it through the Claude API. Hold the code in a string, embed that string in a user message, and set a reviewer persona with the `system` parameter:

```typescript
import Anthropic from "@anthropic-ai/sdk";

const client = new Anthropic();

const buggyCode = `
function add(a, b) {
  return a - b;
}
`;

const response = await client.messages.create({
  model: "claude-sonnet-5",
  max_tokens: 2048,
  system: "You are a terse senior code reviewer. Give feedback in one paragraph.",
  messages: [
    { role: "user", content: `Review this code:\n${buggyCode}` },
  ],
});

for (const block of response.content) {
  if (block.type === "text") {
    console.log(block.text);
  }
}
```

Run against `claude-sonnet-5`, it reports in one paragraph that `add` is subtracting.